An advertiser who wants a matrix of differentiated ad creative, for either paid search or social, with claims that can be verified and a message that can be tested, has a matching skill in the Claude marketplace. Automations.app includes it in its PPC & Paid Media Skills plugin, whose listing names this drafting skill `ppc-ad-creative-brief`.